A two-person team behind a birdwatching log uses a hosted login service, and users land back on that company's address after approving access with their Claude account. The team can't edit that company's DNS and fears launch is blocked.

It isn't. With Sign in with Claude, currently a beta, the redirect URI is the address the browser returns to after sign-in. At publishing time it may sit on a different domain from the homepage, including an authentication vendor's, with no proof. Only the homepage's domain gets proven.

The rule tightens once the OAuth app is live. Any new redirect URI other than `localhost`, `127.0.0.1`, or `[::1]` must then be on a proven domain, and the homepage must be as well. Register every vendor address you expect to need in the Claude Console before clicking **Submit for review**.